**Asking for related outputs in one prompt**

Asking for related outputs in one prompt is a technique for keeping controls documents consistent in Claude Cowork. The user names the process narrative, the risk and control matrix and the flowchart together in a single request. Claude then produces three files that agree with each other, and a given step number refers to the same thing in each of them.